**Q: I'm building an MCP server and learn best from samples. What does a full tool-listing result look like, with paging and caching included?**

Here is the example `tools/list` result (type `ListToolsResult`) from the Model Context Protocol (MCP) 2026-07-28 schema:

```json
{
  "resultType": "complete",
  "tools": [
    {
      "name": "get_weather",
      "title": "Weather Information Provider",
      "description": "Get current weather information for a location",
      "inputSchema": {
        "type": "object",
        "properties": {
          "location": {
            "type": "string",
            "description": "City name or zip code"
          }
        },
        "required": ["location"]
      },
      "icons": [
        {
          "src": "https://example.com/weather-icon.png",
          "mimeType": "image/png",
          "sizes": ["48x48"]
        }
      ]
    }
  ],
  "nextCursor": "next-page-cursor",
  "ttlMs": 300000,
  "cacheScope": "public"
}
```

It lists one tool, `get_weather`, which requires a `location` string and has a 48x48 PNG icon. `nextCursor` is the opaque pagination token signaling that more results may be available. The cache hints are `ttlMs`, here 300000 milliseconds of freshness, and `cacheScope`, here `"public"`, which allows serving the response across authorization contexts.